A 3D-printing shop's agent told Claude that a slicing job was running, got an empty response, and left it out of the history. The job has now finished, and the last message is still the one with the running result.

In a loop for async tools on the Claude Messages API, when no response has been stored since the last `user` message of tool results, new results go into that same message. A call's newer result replaces its older one, matched by `tool_use_id`. In Python:

```python
last_results = {}  # cleared whenever a Claude response is stored

def add_results(results):
    if last_results:
        messages.pop()
    for result in results:
        last_results[result["tool_use_id"]] = result
    messages.append({"role": "user", "content": list(last_results.values())})
```

Replacing is right when a final result follows a call's first running result. Progress updates have the same `status` as a first running result and need different handling.